**Q: Security review question. Our rule has `subject_prefix` set to `system:serviceaccount:prod:worker`. Would a pod running as `system:serviceaccount:prod:worker-canary` slip through and reach the Claude API?**

It would not. Despite the name, `subject_prefix` on a Workload Identity Federation rule is an exact match unless the value ends in `*`.

```text
system:serviceaccount:prod:worker     exact match
system:serviceaccount:prod:worker*    prefix match
```

With the first value, only a JWT whose subject is exactly `system:serviceaccount:prod:worker` satisfies the matcher. With the second, any subject starting with that string does, and `worker-canary` would be included. During the review, look for a trailing `*` in each federation rule, since that character is what widens the match. Any other matchers on the rule must pass as well.